**Four integration points compared: Claude Code 2.1.84 to 2.1.86**

External software can connect to Claude Code at several places. The table compares four that changed across these releases.

| Integration point | Typical user | Identifier | Release |
|---|---|---|---|
| API request headers | Proxy operator | `x-client-request-id`, `X-Claude-Code-Session-Id` | 2.1.84, 2.1.86 |
| PreToolUse hook | Headless integration | `updatedInput`, `permissionDecision: "allow"` | 2.1.85 |
| MCP `headersHelper` script | MCP server user | `CLAUDE_CODE_MCP_SERVER_NAME`, `CLAUDE_CODE_MCP_SERVER_URL` | 2.1.85 |
| Deep link | Author of a launch URL | `claude-cli://open?q=…` | 2.1.84, 2.1.85 |

The two headers do different jobs. The earlier one, `x-client-request-id`, helps debug timeouts, while `X-Claude-Code-Session-Id` lets a proxy group requests by session without reading the body.

A deep link and a PreToolUse hook both bring text in from outside, at different moments. The link pre-fills a prompt: its query may run to 5,000 characters since 2.1.85, long prompts show a "scroll to review" warning, and since 2.1.84 the link opens in the preferred terminal instead of the first one detected. The hook acts during a session. By returning `updatedInput` together with `permissionDecision: "allow"`, it satisfies `AskUserQuestion`, so an integration without the terminal interface can gather answers in its own UI.

The MCP variables concern connections to external tool servers. They tell a `headersHelper` script which server it is handling, so one script covers many. For servers that use OAuth, 2.1.85 finds the authorization server by following RFC 9728 Protected Resource Metadata discovery.